Whenever the assistant passed a big file to a tool, Rashid's reporting script dies with a JSON parse error. Smaller tool calls parse without trouble.

His data comes from the Claude Compliance API's local session messages endpoint, where a `tool_use` block records a tool invocation requested by the assistant. The block has an `id` (a string or null), the tool's `name`, and `input`, which holds the arguments as a JSON-encoded string. When `truncated` is true, `input` was cut mid-document and is not valid JSON.

Rashid should check `truncated` before parsing and treat a shortened input as plain text. To get more of each input than the default 10000 bytes, he can request the server maximum, approximately 1 MiB:

```
GET /v1/compliance/apps/sessions/local/{local_session_id}/messages?tool_use_input_max_bytes=-1
```

The check should stay in place, since an input beyond that maximum is still cut.